The Context7 plugin in the Claude marketplace, Upstash's MCP server for documentation lookup, comes with two main tools. The first, `resolve-library-id`, takes a library name and matches it to a Context7-compatible identifier. The second, `query-docs`, retrieves the documentation for specific libraries.